Suppose a workflow run in the Claude Managed Agents beta paused at the session's budget and then picks up again. On a session whose agent has dynamic workflows turned on, the stream reports that resume with the same event type that reported the run's start: `workflow_run.status_running`. A resume that follows an interrupt is different, since it might not send the event. Timing at the beginning also varies. Some time can pass between `workflow_run.created` and the start, and `workflow_run.status_idle` might come first for a run that begins idle.